The Resend connector, an MCP server listed in the Claude marketplace, includes access to logs. It can list Resend API request logs and inspect them. The inspection covers the full request bodies and the full response bodies. Logs are one of the feature areas in the connector's listing, alongside others such as emails, domains, API keys and webhooks.